Enterprise-wide rollouts at financial firms can draw on consulting partners, with Slalom, PwC, KPMG, Deloitte, and Accenture among those that Anthropic names. Alongside the partners, Anthropic supplies onboarding and training tailored to the customer and a solutions team dedicated to financial services. This support is what customers receive when they deploy Claude for Financial Services.